A developer setting up a styling workflow for her team wants to know two things: where she can see all the ready-made looks side by side, and where the exact colors and fonts of each one are written down.

In the theme-factory skill from Anthropic's anthropics/skills repository, these live in two places. The file `theme-showcase.pdf` shows all 10 pre-set themes visually, so it is the place to compare them by eye. The complete specification of each theme is defined in a file in the `themes/` directory, which holds the color palette with hex codes, the font pairings for headers and body text, and the theme's visual identity. She browses the PDF to pick a theme and opens the matching file in `themes/` for the exact values.